**Q: I run clinical operations and I'm deciding who on my staff should try the Medidata connector in Claude. Which jobs is it meant for?**

The Medidata connector in Claude is intended for four roles:

- **Clinical Feasibility Leads/Strategists**, who define global site criteria and validate that the proposed site list aligns with recruitment goals and protocol requirements.
- **Study Managers**, who review final site recommendations and make the final decision on site approvals.
- **Site Selection Managers/Specialists**, who build preliminary site and investigator lists and turn feasibility survey responses into ranked selection packs for sponsor review.
- **Country Managers**, who validate proposed site lists through local networks and oversee local Site Qualification Visits.

The connector's Site Ranking service needs a subscription to Medidata's Intelligent Trials/Study Feasibility application, while Platform Help is open to all Medidata platform users.